**Q: My understanding is that the Zoom plugin's example builds the Meeting SDK signature in the browser, since that's where the SDK runs. Correct?**

No. In the Pattern 3 example (REST API + Meeting SDK events) of the Zoom plugin in anthropics/knowledge-work-plugins, the signature is generated on the backend and then sent to the frontend. It is a JSON Web Token (JWT) with the header `{ alg: 'HS256', typ: 'JWT' }`. The code creates it with `KJUR.jws.JWS.sign('HS256', ...)` from the `jsrsasign` library and signs it with the value of the `ZOOM_SDK_SECRET` environment variable.

```javascript
const KJUR = require('jsrsasign');

const header = { alg: 'HS256', typ: 'JWT' };

KJUR.jws.JWS.sign(
  'HS256',
  JSON.stringify(header),
  JSON.stringify(payload),
  process.env.ZOOM_SDK_SECRET
);
```

The `payload` object holds the claims, including the SDK key, meeting number and role.